A paint manufacturer withdrew color code `VX-204` and wants Claude to stop putting it into orders. Its developer checks one argument, `sku`, on one tool name, and a call carrying the code under another field gets past.

Inference hooks, available only to Claude Enterprise organizations, sends the company's AI security server a tool call frame listing Claude's tool calls. The protocol fixes the fields, not the values a given tool arrives with. `tool_name`, the fields of `input` and the `tool_info` values can vary by Claude product and by conversation, and can change over time. Searching all of `input` works whatever label the tool carries:

```python
import json

def mentions_code(frame):
    return any(
        "VX-204" in json.dumps(block.get("input"))
        for block in frame["messages"][-1]["content"]
        if block["type"] == "tool_use"
    )
```

When this Python check returns `True`, the server denies the frame, and that verdict covers every call in it.